An inventory-management company is porting a Python prototype to a Java backend and a Go worker. The prototype uses compaction (Claude API beta, header `compact-2026-09-04`) on Claude Fable 5.1 and controls how mismatched thinking blocks are handled. Searching the other SDKs for the snake_case field names is the wrong approach, because the casing differs by language.

| Field | Java and PHP SDKs | C# and Go SDKs |
| --- | --- | --- |
| `prefix_mismatch_behavior` | `prefixMismatchBehavior` | `PrefixMismatchBehavior` |
| `input_transformations` | `inputTransformations` | `InputTransformations` |
| `block_binding` | `blockBinding` | `BlockBinding` |

`block_binding` sits inside the `thinking` setting and holds `prefix_mismatch_behavior`. That field decides the outcome when a thinking block fails the prefix check against the conversation that produced it: `"error"` returns a 400, while `"drop_block"` lets the request succeed. It needs the `thinking-binding-controls-2026-08-01` beta header. `input_transformations` is the response array listing dropped blocks.